The Salesforce Development plugin for Claude Code resolves its capabilities in three tiers, taken in a stated order. Skills come first. The Salesforce CLI is the second tier, and Salesforce MCP is the third. This ordering is given in the plugin's Claude marketplace listing, which describes it as the foundation plugin for apps and agents on the Salesforce Platform.